Every night, a museum's digitization project turns long oral-history transcripts into annotated records. Some records need about 200k tokens of output, so the developer splits each job in two and glues the halves together.

The split exists because Claude Haiku 5.5 (`claude-haiku-5-5`) has a 128K output limit on the synchronous Messages API. Since nobody is waiting on these overnight results, the Message Batches API is the better fit. There, Claude Haiku 5.5 supports up to 300k output tokens when the request includes this beta header:

```
output-300k-2026-03-24
```

Both conditions matter: the 300k limit is in beta, and it applies on the Message Batches API with that header. Batch requests also get a 50% discount on input and output. A 200k-token record fits under the higher limit, so the gluing step can go.